Why would a fetch of an `arxiv.org` page come back as an error in Claude Managed Agents while searches never show anything from that site? One cause lies in the environment: under `limited` networking, `web_fetch` gives an error result for hosts the environment has not listed, and `web_search` drops results from them. With nothing listed, neither tool yields a page or a result. The list to check is the environment's `allowed_hosts`.